A link in the Verification Portal can get blocked simply because someone opened the portal from the company's internal Anthropic organization, or selected that organization after signing in. The risk lasts until the internal organization has been linked to the customer-serving one. It applies to companies that provide their customers with Enterprise Frontier Safeguards (EFS), so they should stay out of the internal organization in the portal until then.